The **Set a monthly spend limit** screen gives a customer two choices during approval for Linked billing, which is in beta on the Claude API. They can type the app's spend cap, meaning the most the developer's app can bill them each month, as a whole number of US dollars such as 200. Or they can click **Continue without a limit** and confirm that choice. The amount field is empty when the screen opens.